**My transcript store saves only user and assistant turns. After replaying a sub-agent's transcript, thinking fails to verify. Related?**

Likely, if that transcript contained `role: "system"` messages mid-conversation. With preserved thinking, the Claude API compares the conversation before each replayed `thinking` block to what was originally sent, and those system messages are part of it.

Two patterns cover this. `system_blocks_stripped` means several mid-conversation system messages were dropped, which is what happens when a sub-agent transcript is replayed without them. `system_block_rerendered` means one such message was regenerated in place with different content.

Change the store so it persists system messages along with the rest of the transcript, then replay them verbatim.